An open-source maintainer has just untangled a dependency file that someone changed by hand. Before letting Claude Code work in the repository, she wants that file and her local environment settings kept away from direct edits.

Protection hooks cover this. A hook is a command that runs automatically on a Claude Code event. The claude-automation-recommender skill, from the claude-code-setup plugin, has a quick reference that tells Claude to recommend a hook blocking `.env` edits when it finds `.env` files, and a hook blocking lock file edits when it finds lock files such as `package-lock.json`, `yarn.lock`, `Cargo.lock` or `poetry.lock`. Both are PreToolUse hooks. The stated reasons are to prevent accidental secret exposure and that "Lock files should only change via package manager". She can start the read-only analysis by asking:

```
"recommend automations for this project"
```